Subscribers to a genealogy research service get a monthly usage meter, and the meter keeps reading lower than the bill from Anthropic. The backend adds up `input_tokens` and `output_tokens` from each response's `usage`, and the gap appears only in long sessions whose history was summarized.

Those sessions use on-demand compaction, a Messages API beta (header `compact-2026-09-04`, select models) in which a request carrying the `compaction` parameter returns a summary block and no reply. Because Claude generated no reply, both top-level token fields on that response are zero, even though the summarization call was billed. The real consumption is recorded in `usage.iterations`, under the `compaction` entry.

The fix is to change what the meter reads: total a conversation's consumption by summing the entries of `usage.iterations`, and stop relying on the top-level `input_tokens` and `output_tokens`.